Before his platform's first live call, Dmitri wants a test fixture that mimics what comes back when his code reads one of Anthropic's lists of qualifying organizations. Anthropic has approved his platform for this, a condition for calling the endpoint at all.

The Claude API's beta Get Eligibility List endpoint answers a successful request with HTTP 200 and a `BetaEligibilityList` object, which is one version of the list of organizations that meet an Anthropic policy's definition. The example response makes a usable fixture:

```json
{
  "id": "elst_011CZkZEw1jJdr7oATSiWoB2",
  "created_at": "2026-11-20T17:00:00Z",
  "file": {
    "sha256": "9f86d081884c7d659a2feaa0c55ad015a3bf4f1b2b0b822cd15d6c15b0f00a08",
    "size_bytes": 5641440
  },
  "policy": "efs_edc_20261119",
  "type": "eligibility_list"
}
```

Here `id` is the version's `elst_...` identifier, `created_at` is a timestamp, `file` is a nested object, `policy` names a policy, and `type` is `"eligibility_list"`. Dmitri writes his parser tests against those five fields.